**Invite creation under automatic provisioning (Claude Enterprise Admin API)**

Invite creation is the Admin API write that asks a new person to join a Claude Enterprise organization, and it requires the `write:members` scope. It returns 400 when the organization's identity provider provisions users automatically. Both forms of automatic provisioning trigger the error: JIT and SCIM. Read requests are not affected, so listing invites and members continues to work in such an organization.